A chief of staff is reserving time on a leadership agenda to review a report about two rival products, and he needs to know what parts the report will contain. A brief produced by the competitive-brief skill, from the product-management plugin in Anthropic's anthropics/knowledge-work-plugins repository, has seven sections in this order:

1. Competitor Overview
2. Feature Comparison
3. Positioning Analysis
4. Strengths and Weaknesses
5. Opportunities
6. Threats
7. Strategic Implications

The early sections describe the competitors: who they are, how their capabilities compare, how they present themselves, and where they excel or fall short. Opportunities and Threats turn to what this means for the team's own position. Strategic Implications ties the analysis back to product strategy. Claude writes these sections in the third step of the skill's workflow, after scoping and research.